**Q: Which credentials and permissions does my backend need to create user profiles on Claude Platform on AWS?**

Use the same base URL and authentication that belong to Claude Platform on AWS. A user profile is the record that lets a request be attributed to one of your end customers, and on this platform you create it inside your own Claude Platform on AWS organization. Whichever principal makes the call must be granted the user profile IAM actions.

There is no linking step, provided the profiles are created in that same organization. That condition matters: "nothing to link" doesn't cover profiles that a different organization created, so for those, read the guidance on requests that return a `400`.